**Counting a session's events by polling in Go**

To find out how many events a Claude Managed Agents session has recorded, a Go program can poll the event list with a single loop and no paging code. Each event exposes `Type` and `ID`. When the loop finishes, `iter.Err()` still has to be examined. The Anthropic Go SDK method for this is the beta `client.Beta.Sessions.Events.ListAutoPaging`, given the session ID and empty `anthropic.BetaSessionEventListParams{}`.

```go
count := 0
iter := client.Beta.Sessions.Events.ListAutoPaging(ctx, session.ID, anthropic.BetaSessionEventListParams{})
for iter.Next() {
    event := iter.Current()
    fmt.Println(event.ID, event.Type)
    count++
}
if err := iter.Err(); err != nil {
    panic(err)
}
fmt.Println(count)
```